**Telling a scaffold from a giveaway in social studies**

Whether a support for a below-level student counts as a scaffold depends on who does the disciplinary thinking. If the student still does it, the support qualifies; if the support does it on the student's behalf, it does not. The aim is to keep productive struggle in place, so answers stay unrevealed and the historical or civic reasoning demanded by the standard stays intact. Anthropic's `k12-lesson-differentiation` skill, which adapts lessons into tiered versions, sets out this goal and test as rule R4 of its social studies reference file.